The RainFocus connector is listed in the Claude marketplace on claude.com. It lets users manage four parts of their RainFocus-powered events from Claude: attendees, sessions, exhibitors, and meetings. RainFocus, the product it connects to, is described in the listing as an enterprise platform for event marketing and management. The listing carries an "Add to Claude" link.